**In the Managed Agents chat quickstarts, what is the front end responsible for and what does the session handle?**

The chat framework's job is rendering the chat surface. Behind it, a managed session, meaning a running agent instance within an environment, executes the agent loop server-side. That session takes care of three things:

- It holds the transcript of the conversation.
- It runs tools in a sandbox.
- It streams events, which the front end then renders.

This split is the same across all three Claude Managed Agents (beta) chat quickstarts in `anthropics/claude-quickstarts`: the ones for Vercel's Chat SDK, assistant-ui and CopilotKit (AG-UI). Because sessions are stateful resources, their transcripts persist until you delete them.